`agents/slack-assistant.md` is the file to edit for agent-side changes in the Slack × Claude Managed Agents quickstart of anthropics/claude-quickstarts. After editing it, a bare apply command from the `ant` CLI publishes the edit as a new agent version:

```bash
ant apply --yes
```

Changes on the session side go elsewhere, in `src/agent.ts`. An extension to the bridge may touch either file or both.